An online furniture store runs two Claude workloads on Amazon Bedrock. Its shopping assistant uses a Claude 4.7 model, and its nightly catalog-tagging job still uses an older Claude model. An engineer plans to bump one shared configuration value so that both jobs move to the newest API version together.

On Bedrock, that shared switch is the wrong design, because availability depends on the model. API version `2026-10-21`, the latest dated version of the Claude API, is available on Amazon Bedrock for Claude 4.7 and later models. For Claude models earlier than 4.7 on Bedrock, developers should keep the API version they use today.

The engineer splits the setting in two. The shopping assistant on Claude 4.7 can adopt `2026-10-21`, in line with Anthropic's recommendation to use the latest version whenever possible. The tagging job keeps its present version as long as it runs on the earlier model.